Rafael manages cloud infrastructure at a media firm that reaches Claude through Google Cloud in the Anthropic managed setup. He already works with gcloud every day and wants to check his organization's telemetry export targets from the terminal.

For Google Cloud (Anthropic managed), List Telemetry Destinations is called through `claude.googleapis.com` with a gcloud access token:

```bash
curl https://claude.googleapis.com/v1/projects/$ANTHROPIC_GOOGLE_CLOUD_PROJECT/locations/global/claudeOrganization/invoke/v1/organizations/telemetry_destinations \
    -H 'anthropic-version: 2026-10-21' \
    -H "Authorization: Bearer $(gcloud auth application-default print-access-token)"
```

His project goes into the URL through `$ANTHROPIC_GOOGLE_CLOUD_PROJECT`, and the location segment is `global`. The endpoint's own path, `/v1/organizations/telemetry_destinations`, follows `claudeOrganization/invoke`. The bearer token is produced inline by `gcloud auth application-default print-access-token`. Rafael gets back the organization's destinations, newest first.